**Q: I assumed the Bedrock region setting in `ant` only affects the `beta:bedrock:*` commands and that ordinary message requests ignore it. Is that right?**

Only half of it. As introduced in Anthropic CLI 2.15.0 (2026-12-01), the `ant beta:bedrock:*` commands did require an Amazon Bedrock region, supplied through `--bedrock-region` or `ANTHROPIC_BEDROCK_REGION`. With that region in use, however, `ant messages create` went to Amazon Bedrock too. "In use" matters here, because settings such as `ANTHROPIC_API_KEY` or a profile named with `--profile` took precedence over the region, and `ant auth status` showed which one applied.

The same release added `--bedrock-base-url`, with the environment variable `ANTHROPIC_BEDROCK_BASE_URL`, which sent requests to another URL.